**Q: Besides HTTP traffic, what does Anthropic's Rust crate log? I'd like to hear about deprecated models and auth trouble before they bite me.**

Two log targets of the `anthropic` crate (public beta) cover that, once your program adds a `tracing` subscriber or a `log` logger.

The `anthropic` target emits `warn` events for deprecated models and thinking settings, for lists that end early, and for refusal fallbacks that fail or have no state. At `info` it reports invalid response fields that did not fail the call, and at `debug` it notes a missing tracer provider.

For authentication, look at `anthropic::credentials`. That target logs failures to refresh a token, credentials that hide other credentials, and unknown settings in profiles.